**Skipping the Bedrock model list lookup**

Reading model lists from Amazon Bedrock is optional for a self-hosted Claude Managed Agents server. The purpose of the lookup is to make models newer than the server's release usable by agents, and it depends on the AWS signing identity holding `bedrock:ListInferenceProfiles` and `bedrock:ListFoundationModels` on resource `*`. If you don't want the server to read those lists, set `inference.list_models` to `false`.